**How can I see what each Claude Platform workspace is spending?**

*We split our Claude API traffic into several workspaces. Which API breaks consumption down per workspace? I've also heard that the default workspace just shows up as null.*

Use the Usage and Cost Analytics API. It tracks usage and costs by workspace (a workspace is a subdivision of your organization for a project, environment or team), and it is the recommended tool for monitoring workspace-level consumption.

What you heard about null applies to the legacy Usage and Cost API, whose reports show `null` as the default workspace's `workspace_id`. The Usage and Cost Analytics API behaves differently: it reports the default workspace's usage and cost under that workspace's own `wrkspc_` ID, just as it does for any other workspace.